**Top-level outcome or nested outcome: which is authoritative?**

Either one. When a Claude Managed Agents (beta) tool call is evaluated under the `auto` permission policy, the nested `evaluation.evaluated_permission.type` repeats the event's top-level `evaluated_permission` string:

```json
{
  "evaluated_permission": "deny",
  "evaluation": {
    "type": "auto",
    "evaluated_permission": {"type": "deny", "reason_code": "high_risk"}
  }
}
```

The shapes differ: the top-level field is a plain string, while the nested one is an object with a `type`. What the nested object adds is `reason_code`, present on `ask` and `deny` outcomes. Use that code to branch in your client and keep it in audit records. It is not text for end users, so don't display it to them.